**MDM profile delivery model**

An MDM profile delivers the full configuration for Claude Desktop on third-party (3P), which is Claude Desktop plus a managed configuration that activates third-party inference. The configuration is exported as a `.mobileconfig` or `.reg` profile, or deployed as the Linux configuration file (Claude Desktop on Linux is in beta). Settings live in the profile and are identical for every device it targets. To give different values to different users, create separate profiles per device group.